**Q: What are all the things that can trigger `CHAIN-BREAK`? I'm new to this script and want a list to debug against.**

`prefix_diff.py` compares consecutive request bodies captured from one Claude API conversation, to find edits that break preserved thinking on models such as Claude Mythos 5.2. Look for these causes when its `!` line prints `CHAIN-BREAK`:

1. A thinking block was removed from the middle of the already-sent sequence.
2. Thinking blocks came back reordered.
3. Summarized messages were not removed.

The first two are changes that the API rejects, because kept blocks must form one contiguous window of the original sequence. Dropping blocks from the front, the back or both is allowed. The line counts in the exit status, so fix the cause.